A public library's catalog assistant shows book suggestions as cards, which Claude fills in by calling a tool. The display code also grabs a sentence of text from every reply and crashes whenever there isn't one. Besides the library's own functions, which are client tools, the requests include server tools.

Moving this Messages API assistant to Claude Opus 5.6 brings in two tool-related checklist steps, and both apply whichever model the library used before.

First, because the model answers through a tool, the code has to handle responses with no text. The developer changes the display so that a reply with no sentence still renders its cards.

Second, because server tools and client tools are both in use, the tool loop needs checking. The developer reviews that loop and runs it against `claude-opus-5-6` in a development environment before patrons see the new model.